**devexpress-xaf-business-logic**

`devexpress-xaf-business-logic` belongs to Dx Xaf, the Claude marketplace plugin for DevExpress XAF (eXpressApp Framework). The skill implements XAF CRUD operations and business logic with `IObjectSpace`. Its description says to use it when creating, reading, updating, or deleting objects, when calling `CommitChanges`, and when handling ObjectSpace events such as `Committing` and `Committed`.